Credit, Do not credit and Partially credit are the three possible outcomes for a witness whose credibility determines a finding, and each must come with a stated basis. Ahead of that verdict, the memo notes whether the account is internally consistent, what evidence corroborates or undermines it, any motive, and demeanor. The demeanor line depends on what the attorney saw in an in-person interview, so it stays empty when that does not apply or nothing was observed. This format comes from the memo template in the internal-investigation skill of the employment-legal plugin, in Anthropic's claude-for-legal repository.